**Q: I've set up Discord bots before. For the Claude Code Telegram plugin, am I right that there's no server invite, and I just message the bot to link my account?**

Yes. Unlike Discord, there is no server invite step, because Telegram bots accept direct messages (DMs) immediately. Linking your account is called pairing. With Claude Code running under the `--channels` flag, DM your bot on Telegram, and it replies with a 6-character pairing code. Then run this in your Claude Code session, with that code in place of `<code>`:

```
/telegram:access pair <code>
```

Your next DM reaches the assistant. Pairing also handles the lookup of your Telegram user ID, so you never have to touch numeric IDs yourself.